Halfway through her setup interview, an evening-program student gave one date for an exam and later gave another. She also named the state where she plans to sit the bar but never said when. The cold-start-interview skill of the law-student plugin, in Anthropic's claude-for-legal repository, handles both loose ends in a re-read that happens before the practice profile is written. For specifics that drifted between sections of the interview, such as professor names, class abbreviations and dates, Claude is told to confirm the final values. For skipped gaps, such as a class with no exam format captured or a bar jurisdiction with no target date, Claude is told to offer to fill them right then. The aim is to avoid leaving them for a later full re-interview with `--redo`.